**Does Anthropic's retail guide put a number on quality for AI pilots?**

It gives one. Among the success metrics for pilots, Anthropic's Enterprise AI Transformation Guide for Retail lists 95% accuracy in product information as a quality metric. Its other two quality metrics carry no figure: customer service satisfaction that matches or exceeds that of human agents, and ratings of brand voice consistency. Quality is one of several dimensions the guide says pilot metrics typically cover, alongside adoption, efficiency, customer impact, revenue and margin impact, and satisfaction scores. The guide advises agreeing on such metrics with stakeholders before the pilot launches.